Dana, a freelance developer, wants her business partner to be able to send private messages to her Telegram bot, while strangers who find its username are handled separately. She uses the Telegram plugin for Claude Code.

Two keys in `~/.claude/channels/telegram/access.json` cover this. The top-level `allowFrom` is an array of the numeric Telegram user IDs allowed to DM (direct message) the bot, each written as a string. The key `dmPolicy` sets the handling for DMs from senders who are not in `allowFrom`.

```jsonc
{
  "dmPolicy": "pairing",
  "allowFrom": ["412587349"]
}
```

With `"pairing"`, an unknown sender receives a pairing code and the message is dropped. The list holds numeric IDs because Telegram usernames are optional and can change, while numeric IDs are permanent. Dana's partner can learn their ID by messaging @userinfobot, and Dana can add it with `/telegram:access allow 412587349`.